# Planning note: translating a long novel in one Claude Opus 5.5 response

**The job.** A publisher wants a full translation returned as a single output, and expects about 110,000 words.

**Sizing.** The number of words per token depends on the tokenizer. On the current one, introduced with Claude Opus 4.7, 1M tokens holds roughly 555k words or 2.5M Unicode characters. Models before it fit about 750k words in the same space, and the estimate given for 200k tokens is roughly 150k words. At the 555k rate, 110,000 words comes to about 198k tokens. At the older rate it would be about 147k. Both figures are rough, and both exceed 128K.

**Route.** The 128K maximum output of Claude Opus 5.5 is the limit of the synchronous Messages API. The Message Batches API lifts the ceiling to 300k output tokens when the beta header `output-300k-2026-03-24` is used, so the job goes there. The larger limit is a beta capability.

**Cost.** Base rates for Claude Opus 5.5 are $20 per million output tokens and $4 per million input tokens, and the Batch API discounts both by 50%. An output of 198k tokens would cost about $1.98 at the batch rate. Fast mode is the other option that changes the price: it returns output faster at premium pricing, and this job has no need for speed.

**Substitutes.** If the publisher tries another model, it has to be one of the nine that support the header:

- Claude Opus 4.6, 4.7, 4.8, 5 and 5.5
- Claude Sonnet 4.6, 5 and 5.5
- Claude Haiku 5.5